Agent Skills are capped at 20 per request on the Claude API. A role in an organization may need more Skills than one request supports, and two approaches are worth considering in that case. The first is consolidating narrow Skills into broader ones. The second is routing requests to different Skill sets according to the type of task.